**Test plan: guarding the Claude Mythos 5.1 lookup tables**

Our Python billing module keeps tables of model IDs and prices for Claude Mythos 5.1, a model that Anthropic makes available only to organizations verified through its verification programs. These assertions pin the values; the dictionary keys are our own labels.

```python
IDS = {
    "claude_api": "claude-mythos-5-1",
    "bedrock": "anthropic.claude-mythos-5-1",
    "bedrock_runtime": "global.anthropic.claude-mythos-5-1",
    "gcp_google_managed": "claude-mythos-5-1",
    "gcp_anthropic_managed": "claude-mythos-5-1",
    "foundry": "claude-mythos-5-1",
}
USD_PER_MTOK = {
    "input": 10, "output": 50,
    "write_5m": 12.50, "write_1h": 20, "cache_read": 0.25,
}

def test_six_platforms():
    assert len(IDS) == 6

def test_only_bedrock_is_prefixed():
    prefixed = {k for k, v in IDS.items() if v != "claude-mythos-5-1"}
    assert prefixed == {"bedrock", "bedrock_runtime"}

def test_cache_read_ratio():
    assert USD_PER_MTOK["cache_read"] / USD_PER_MTOK["input"] == 0.025
```

`test_six_platforms` fails if someone drops an offering. The full set is the Claude API, Amazon Bedrock, Amazon Bedrock (bedrock-runtime), Microsoft Foundry and two variants of Claude Models on Google Cloud, one Google managed and one Anthropic managed.

`test_only_bedrock_is_prefixed` catches a prefix copied to the wrong row. Amazon Bedrock and Amazon Bedrock (bedrock-runtime) are the only platforms whose IDs differ from the plain form, and they also differ from each other.

`test_cache_read_ratio` protects against a shared constant. Prices are dollars per million tokens: $10 in, $50 out, $12.50 to write a 5-minute cache entry, $20 to write a 1-hour entry and $0.25 to read from the cache. That read price is 2.5% of input, the percentage that also holds for Claude Fable 5.2, Mythos 5.2 and Fable 5.1. When the module gains other models, each needs its own ratio: 5% for Claude Opus 5.6, Opus 5.5, Sonnet 5.6 and Sonnet 5.5, and 10% as the general rate.